An unfinished span and an empty span look alike as complaints, but a streamed Claude call produces them for different reasons. Tracing ends only after the application reads the stream to completion or closes it. Capturing the model response needs content mode (`traces.content_mode` set to `content`) and a stream read through `messages.stream()` or your language's counterpart, such as Go's `Messages.NewStreaming()`. Fixing one symptom doesn't fix the other. Both appear on the Anthropic SDK's OpenTelemetry span named `anthropic.messages.create`.